Forwarding access to a shared Claude chat doesn't work. Suppose Maya invites Tom to a chat on claude.ai, and Tom passes the message on to a friend: the friend can't open the chat, because the link accepts only the address Maya typed in. The fix is for Maya to invite the friend herself. The friend then receives their own invite email, which shows Maya's name, the chat title and a link to the chat.